Users who show up as "Unassigned" in Claude Enterprise after a directory sync had no seat available, which is why seat counts should be verified beforehand. Preparation also includes mapping IdP groups to the Enterprise organization with group mappings turned on for automatic seat assignment, and making sure Claude Code is enabled and, where custom roles or groups scope features, available to developer groups. The sync itself starts with the "Sync" button under Directory sync (SCIM) in Organization settings → Organization and access, the same page where seat types are verified afterward. This process is SCIM provisioning.